**I expected an empty body back from a DELETE. What does the Claude API actually return after I remove someone from an RBAC group?**

You do get a body. The beta Remove RBAC Group Member endpoint (`DELETE /v1/organizations/rbac_groups/{rbac_group_id}/members/{user_id}`, for Claude Enterprise organizations only) returns a `BetaDeletedRBACGroupMember` object. A successful 200 response carries the ID of the role-based access control group, the ID of the user, and a `type` of `rbac_group_member_deleted`:

```json
{
  "rbac_group_id": "rbac_group_012rppKaSVsmTo6NqRDXQXNF",
  "type": "rbac_group_member_deleted",
  "user_id": "user_01WxYzAbCdEfGhJkMnPqRsTu"
}
```

Both IDs are in the response, so you can log which user left which group. Groups provisioned by an identity provider (source type `"scim"`) can't be modified with this call.